**`USER_EXAMPLES.append(extracted_variables)`**

`USER_EXAMPLES.append(extracted_variables)` adds the test case just generated to the running example list in the Claude Cookbook notebook "Generate synthetic test data for your prompt template". Here `extracted_variables` is a Python dictionary of variable names and the values Claude wrote for them. When the notebook's helper `get_test_data` is next called with the list, the saved example is passed to Claude. The hope is a new test case that differs in an interesting way, though that outcome is not guaranteed.

```python
USER_EXAMPLES.append(extracted_variables)
result = get_test_data(prompt_template, USER_EXAMPLES, planning_text)
```